# MCP tunnels in the Anthropic Terraform provider

An MCP tunnel lets Anthropic reach MCP (Model Context Protocol) servers that run inside a private network. The Anthropic Terraform provider, published as `anthropics/anthropic` and currently in public beta, represents such a tunnel through a data source named `anthropic_beta_tunnel`. A data source is the Terraform construct that reads information about an existing object.

Routing depends on hostnames. Anthropic assigns every tunnel a hostname, which the data source exposes as the read-only `domain` attribute. When the host of an MCP server URL is a subdomain of that value, the traffic goes through the tunnel. The assigned hostname is globally unique, and Anthropic never reuses it, even after the tunnel has been archived.

A matching hostname is not enough to make traffic flow. A tunnel refuses MCP traffic until it has a certificate, which the provider models as `anthropic_beta_tunnel_certificate`. A tunnel can therefore have a `domain` and still turn away every MCP request while its certificate is missing.

Two conditions limit where tunnels exist. First, tunnels work only for organizations that Anthropic has enabled. Second, a tunnel belongs to a workspace, specifically the workspace of the workload identity federation token that is used to authenticate.